**Q: Visual Studio says `C2061: syntax error: identifier 'uint32_t'` in my Zoom Meeting SDK project. I figured I'd just add `<cstdint>` at the very top of the file, above everything else. Is that the right spot?**

Not quite. According to the Windows Meeting SDK troubleshooting checklist in the Zoom plugin (part of Anthropic's knowledge-work-plugins repository), the top position belongs to `<windows.h>`, and `<cstdint>` goes immediately after it:

```cpp
#include <windows.h>
#include <cstdint>
```

The checklist applies this rule to every file in the project, so check all of them and not only the one where the error appeared. In each file, `#include <windows.h>` must be the first include and `#include <cstdint>` the second.